Role type, the value listed for each member on the Members page in claude.ai, decides whether custom roles count toward the Security posture page. When the role type is **Custom**, a custom role can give the member access to that page. With any other role type, such as **User** or **Admin**, custom roles give the member no access to it, whatever the role's **Security posture** row says.